A legal team building and deploying a custom legal application is pointed to Claude Platform, while work inside Word, Excel, PowerPoint, or Outlook goes to Claude for Microsoft 365. Matter-level work spanning files and apps falls to Claude Cowork, and chat and research fall to Chat. Anthropic drew this mapping of tasks to four products in its May 15, 2026 article "Deploying Claude across the legal industry."